To call the Claude API through Workload Identity Federation, an Idira Secure Workload Access (SWA) workload requires a service account to act as, plus a federation issuer and a federation rule. You can send their values to the Admin API, or let the Claude Console create them and give you a test snippet containing the IDs. The Console route is the **Connect workload** wizard at `platform.claude.com/keys/workload-identity`, where SWA is added under **New provider** as **Custom OIDC**.